Problematic decomposition boundaries are places where splitting work between agents tends to go badly, and Anthropic's article "Building multi-agent systems: When and how to use them" (January 23, 2026) names three. Sequential phases of the same work are one, because planning, implementing and testing a single feature share too much context. Tightly coupled components are another, since pieces that require constant back-and-forth belong in the same agent. The last is work requiring shared state, where agents that would frequently need to synchronize their understanding should remain together.